Anthropic's guide titled Prompting best practices covers two kinds of advice for developers who prompt Claude. One kind is general prompting guidance. The other is model-specific prompting guidance, which concerns particular Claude models. Because both are in the same guide, it serves someone learning to prompt Claude for the first time as well as someone looking for advice tied to a given model.